Satispay's use of Claude changed how its engineers spent their time, Anthropic's case study reported. Senior engineers were putting more of their time into architecture, and early-career engineers were working with far more independence. The team was planning to ship roughly 50% more features in the first half of the year. CTO Fabio Rapposelli said, "We're moving to a model where the engineer becomes an engineering manager of agents."